# Decision guide: fitting a reply to its reader with /draft-response

**Is this the right skill?** The draft-response skill in Anthropic's customer-support plugin is intended for five kinds of reply: an answer to a product question, a response to an escalation or outage, bad news like a delay or a won't-fix, a declined feature request, and a reply to a billing issue.

**What should the request mention?** Claude is told to parse the user's input for the customer, the situation type, the urgency, the channel, the relationship stage and the stakeholder level, so details on these points give it material to work with. Situation types are question, issue, escalation, announcement, negotiation, bad news, good news and follow-up. Relationship stages are new customer, established, and frustrated/escalated.

**Who is reading?** Stakeholder level means the kind of recipient: end user, manager, executive, technical or business. A quality check made before the draft is presented requires it to suit that level. It should be neither too technical for executives nor too vague for engineers.

**Where will it be sent?** The channel may be email, support ticket, chat or other, and formality is adjusted to match. A separate check covers length, which should be shorter for chat and fuller for email.

**What if the first draft misses?** After presenting it, Claude is told to offer iterations, and each fits a different need:

- If it sounds wrong, have the tone made more formal, more casual, more empathetic or more direct.
- If the content is off, add or remove specific points.
- If the size is wrong, make it shorter or longer.
- If another person needs the message, request a version for a different stakeholder.
- If colleagues must be alerted, accept the internal escalation note.
- If the customer may not reply, have a follow-up message prepared for sending after a number of days.